**Subagents and agent teams in Claude Code**

Claude Code subagents are isolated Claude instances that report back to the main conversation but cannot talk to one another. For tasks in which agents need to communicate, Anthropic recommends agent teams. Agent teams coordinate across separate sessions rather than within one, which makes them heavier and more expensive than subagents.